Adding customer-managed encryption keys (CMEK) or zero data retention (ZDR) for Claude Code does not restore the ability to save comments on Security posture attestations in claude.ai when another data-handling setting blocks them. The blocking setting still applies. Attestations, which record an organization's standing on a security control, still have their fields stored, and any comment that was saved is stored too. One source of such blocking settings is a HIPAA-ready Enterprise plan, under which comments usually cannot be saved.